# Pull request: let the Ruby tool runner compact long research sessions

**Purpose.** Our research agent uses the tool runner in the Claude Ruby SDK with `claude-sonnet-5-6`. This change adds on-demand compaction, a beta in which Claude condenses the conversation into a signed `compaction` block when the application asks.

**What changed**

1. The runner is now created with the `compact-2026-09-04` beta. It does not add that beta by itself.
2. After each response we estimate the size of the next request. Timing is entirely ours, since a compaction request may follow any completed turn. The estimate comes from the last response's `usage`, and the token counting endpoint, given the same messages, is the alternative. Our threshold is set under the model's context window.
3. Past the threshold we call `compact_before_next_turn` on the runner. It finishes the current turn and that turn's tool calls, sends the compaction request, and swaps its history for the returned message.

**Notes for reviewers**

- Waiting for tool calls matters. The API answers 400 when the last `assistant` turn of a compaction request ends in a tool call without a result. Any code of ours that sends the request by hand has to supply those results first.
- We did not remove `stop_sequences`, `output_config.format_` (the Ruby spelling of `output_config.format`) or a `tool_choice` of type `any` or `tool`. The API rejects them on a compaction request, so the runner drops them there and sends them again afterward. Should one of them cause a 400 on that request, the fix is to upgrade the SDK to its latest version.
- On a model with preserved thinking, a 400 stating that a thinking block is `bound to a different conversation` signals a failed prefix check. That error gets handled in code before we compact.